Two similar-looking IDs confuse a developer wiring up a crossword-puzzle generator, who has copied the job's ID into the variable meant for the conversation's ID.

The generator runs on Claude Managed Agents (beta) with a self-hosted environment, and a Python orchestrator starts a container for every work item its poller yields. The worker inside learns what to serve from env vars. The work item's ID is `work.id`, while the session's ID sits one level down at `work.data.id`:

```python
env = {
    "ANTHROPIC_WORK_ID": work.id,
    "ANTHROPIC_SESSION_ID": work.data.id,
    "ANTHROPIC_ENVIRONMENT_ID": work.environment_id,
    "ANTHROPIC_WORK_SECRET": work.secret,
}
```

`ANTHROPIC_BASE_URL` does not come from the work item; the orchestrator passes it through. The secret is the per-session credential, goes only to the sandbox serving that session and is never logged. `ANTHROPIC_ENVIRONMENT_KEY` is left out, since it gives access to every session in the environment.